Good tokens get through a language school's class-scheduling MCP gateway, but nobody has checked that bad ones bounce. Self-hosted Claude Managed Agents includes `check-gateway`, a `cma-server` command that sends a gateway both valid and invalid agent tokens.

It takes its own settings file, `check-gateway.yaml`. Copy in only the server's `mcp` and `agent_identity` sections, plus `limits.mcp_call_timeout` if the server sets it. Then point `key_file` at the signing key's path on the machine running the command, such as `./agent-identity/signing-key.pem`, or `./compose/agent-identity/signing-key.pem` if the directory was moved into `compose`.

```bash
./cma-server check-gateway -config check-gateway.yaml -agent agent_011CYm1BLqPXpQRk5khsSXrs \
  -url https://mcp-gateway.example.com/tickets
```

The `-agent` value must be the ID of an agent that the gateway allows. Run the command with `sudo` if root owns the key.